**Forty open tabs and a deadline**

Owen is a product marketer at a company that makes home water filters. His manager wants an overview of the competitive landscape by Friday. He has forty browser tabs open and a half-filled spreadsheet, and he estimates that reading and comparing everything by hand will take days.

The Research feature in Claude, Anthropic's AI assistant, is built for this kind of job. Research conducts systematic, multi-source investigations that would take hours or days to do manually. Owen can hand his question to Research, framed the way any effective Claude prompt is: context about his company and market, the task of comparing competitors, and rules for the format of the overview. Claude is designed as a collaborator, not a replacement, so Owen still applies his own knowledge of the market and his judgment to the findings.